A research technician has just installed scvi-tools on a new computer, but the lab's sequencing results will not arrive for another week. He wants to see whether the installation can load data before then, and he has no files of his own to try.

The bio-research plugin in anthropics/knowledge-work-plugins handles this in its scvi-tools environment setup reference, which tests an installation with a sample dataset. The dataset is loaded through `scvi.data.heart_cell_atlas_subsampled()` and stored in a variable named `adata`. Printing `adata.shape` confirms that the data loaded:

```python
import scvi
import scanpy as sc

# Load test dataset
adata = scvi.data.heart_cell_atlas_subsampled()
print(f"Loaded test data: {adata.shape}")
```

If the message appears with the dataset's shape, the technician can go on to the rest of the reference's quick test, which creates a model and trains it for one epoch.